The "second test" is a check that Claude Code may report on when you test a GitHub Enterprise Server (GHES) connection. It connects to your self-managed GitHub instance the way Anthropic-hosted cloud sessions do. Two messages mention it:

- `Connection test passed, but a second test failed.`
- `Connection test passed, but a second test could not run.`

In both, the first connection test succeeded and only the second had a problem. GHES support requires a Team or Enterprise plan.